**A single-tenant deployment with no customer token to use**

You plan to confine a single-tenant deployment to billing one customer by giving it that customer's own OAuth access token, and find that none exists. Check what the customer approved. In Linked billing, which is part of the Claude Platform OAuth beta, customers don't have an access token of their own if their approval covered only the deprecated scope. Calling Claude with a separate credential for each customer isn't available for them.